A procurement analyst must recommend an AI vendor for a service team, and her director wants numbers, not impressions. She looks for how another buyer settled the question. One customer quoted on Anthropic's Claude Platform page describes its process: "The decision to choose Claude was entirely data-driven." The customer tested multiple model providers side by side and cited two measures. One was case resolution rates and the other was customer satisfaction scores. According to this customer, Claude "consistently delivered the best results" on both. The quotation names no model version, no competing provider and no figures, so it stands as that customer's summary of its own comparison. The analyst could borrow the method: run providers side by side and compare those two measures.